**Q: The user checked out another branch while a tool was running. What does the next request to Claude Mythos 5.2 look like?**

Put the new value in its own text block in the user message you're about to send, after any tool results in that message:

```json
{
  "role": "user",
  "content": [
    { "type": "text", "text": "Environment update: the current branch is now release-2." },
    { "type": "text", "text": "Run the tests again." }
  ]
}
```

Claude Mythos 5.2 has preserved thinking, so altering earlier content can invalidate the thinking after it. Build `system` and the first message once and resend them unchanged to the Claude API. Mention the branch only when it changes, and leave that block in the history. Dates, files, and other context values follow the same pattern.